**Q: Several of our people also belong to another Claude organization. Can I see when someone changed whether they're forced onto ours in the desktop app?**

Yes. The setting is called "Require this organization in Claude Desktop", and it decides whether members who also belong to another organization must switch to this one in Claude Desktop. Changes to it appear in the Compliance API activity feed (`GET /v1/compliance/activities`) as the update type `claude_desktop_organization_required` (`ClaudeDesktopOrganizationRequired`) within a `ClaudeOrganizationSettingsUpdated` activity. A null `current_value` means the setting is no longer set for the organization, so it is off:

```json
{
  "type": "claude_desktop_organization_required",
  "current_value": null,
  "previous_value": true
}
```